# Finished, Under Way or Planned: Classmethod's Work with Claude Code

Anthropic's customer story about Classmethod, a Japanese cloud integrator, covers work at different levels of completion. The table sorts it by its status at the time of that story.

| Status | Work with Claude Code |
|---|---|
| Finished | Long-standing backlog items, including rich admin dashboards, Grafana MCP chat applications and dark mode implementations |
| Under way | Gradual rollout, in several projects, of mandatory AI-powered self-reviews before pull requests |
| Under way | Extending AI-powered development tools beyond Classmethod's own engineering team to its clients |
| Intended | Development-adjacent tasks such as library updates and detailed design generation |
| Intended | Exploring sub-agents functionality for greater automation |
| Planned | Infrastructure integration for automatic Cloud Run Functions upgrades |
| Planned | Improved UI implementation that adheres to design systems |

The self-reviews were a requirement still being phased in. In them, Claude Code detected security risks along with violations of the DRY and YAGNI principles, so that redundant code and unnecessary complexity were caught ahead of production. For instant context and feedback, Classmethod used the `/explain-pr` and `/review-pr` commands.

The outward-facing work also involved knowledge. By sharing AI-driven development know-how and deployment strategies, Classmethod was positioning itself to help other Japanese companies move to AI-augmented engineering. Anthropic's story describes the company's vision as enabling small teams to match the productivity of much larger organizations with Claude Code.